With an Anthropic API key stored in `ANTHROPIC_API_KEY`, a single terminal command fetches the run history of Managed Agents deployments from the Claude API. The key goes after the word `Bearer` in an `Authorization` header, written in double quotes so that the shell expands the variable:

```bash
curl https://api.anthropic.com/v1/deployment_runs -H 'anthropic-version: 2026-10-21' -H 'anthropic-beta: managed-agents-2026-04-01' -H "Authorization: Bearer $ANTHROPIC_API_KEY"
```

The two other headers set the API version and the Managed Agents beta. The command calls the beta endpoint List Deployment Runs, `GET /v1/deployment_runs`.